`.claude/settings.local.json` is a Claude Code settings file that applies to a single project. LLM gateway variables in its `env` block, such as the base URL and the credential for your organization's proxy to the model provider, take effect for that project only. Claude Code adds the file to your global gitignore when it saves a setting there. If you create the file by hand, or have Claude write it, add it to your gitignore yourself first so that the credential isn't committed by accident.